**Q: Claude drew a diagram right in a chat without asking permission, although we've disabled non-essential services. How do I switch that off?**

Add `mcp__visualize__show_widget` to the `disabledBuiltinTools` key in your managed configuration. The `disableNonessentialServices` key doesn't turn drawings off, which is why you still see them.

What you saw is expected behavior. In Claude Desktop on third-party (3P), version 19.9903.0 or later, Claude can draw charts, diagrams, and question forms inside a conversation, and no approval prompt appears first. Each drawing is displayed in a frame that the app serves itself.